**Q: For the memory feature in Stage 3 of Anthropic's Agent SDK workshop, is that built as a tool or as a hook?**

It uses one of each. In the Claude Agent SDK, a tool is something the model chooses to call, and a hook is a callback the SDK fires automatically on a lifecycle event, invisible to the model. The Stage 3 memory system in the Python workshop splits the job accordingly. Saving is handled by a tool, which lets the model choose what is worth keeping. Recall is handled by a hook, which automatically injects the saved memories into every new conversation, so loading them doesn't depend on the model deciding to do it.